A weather dashboard written in Python needs the raw text of each tool call, and its single shared buffer would mix up separate calls. Manual accumulation with the Anthropic Python SDK solves this with a dictionary keyed by `event.index`, giving each content block its own string. This example uses `claude-opus-5-6` with fine-grained tool streaming (`eager_input_streaming`), which sends fragments unvalidated:

```python
import json
import anthropic

client = anthropic.Anthropic()
tool_inputs: dict[int, str] = {}

with client.messages.stream(
    model="claude-opus-5-6",
    max_tokens=1024,
    tools=[{
        "name": "get_weather",
        "description": "Get current weather for a city",
        "eager_input_streaming": True,
        "input_schema": {
            "type": "object",
            "properties": {"city": {"type": "string"}},
            "required": ["city"],
        },
    }],
    messages=[{"role": "user", "content": "Weather in Paris?"}],
) as stream:
    for event in stream:
        match event.type:
            case "content_block_start" if event.content_block.type == "tool_use":
                tool_inputs[event.index] = ""
            case "content_block_delta" if event.delta.type == "input_json_delta":
                tool_inputs[event.index] += event.delta.partial_json
            case "content_block_stop" if event.index in tool_inputs:
                raw_input = tool_inputs[event.index]
                try:
                    parsed = json.loads(raw_input)
                except json.JSONDecodeError:
                    print(f"Invalid tool input: {raw_input}")
                else:
                    print(f"Tool input: {parsed}")
```

A `tool_use` start creates the entry, each `input_json_delta` extends it, and the stop event parses it. The `event.index in tool_inputs` check skips blocks that are not tool calls.